Which model starts at `high` effort when a Claude API request does not set the parameter? Claude Haiku 5.5, Claude Sonnet 5.6, and Claude Opus 5.6 all begin at `medium`, so among these four current models the answer is Claude Fable 5.2. That model thinks adaptively at all times, has Moderate comparative latency and a June 2026 reliable knowledge cutoff, and costs $8 input / $40 output per million tokens, which is quadruple Sonnet 5.6's base price.